**I heard I can try the Twelve Data connector for Claude with a free key and only pay if I need more. True?**

That's right. A free API key for Twelve Data is available at twelvedata.com, and the connector's Claude marketplace listing points to it under "Getting started." Paid plans unlock three things: higher rate limits, real-time data and premium datasets. The premium datasets include extended fundamentals and global exchange coverage. Real-time data deserves particular notice, since the connector advertises real-time prices while the listing names real-time data as one of the things that a paid plan unlocks.